Priya is adding sign-in to a desktop research assistant that talks to remote Model Context Protocol (MCP) servers. Before an authorization server will issue her app an access token, it has to know which app is asking, and she wants the full list of ways to establish that.

This step is client registration. The MCP authorization specification, version 2026-07-28, supports three mechanisms:

- **Client ID Metadata Documents**: the client's ID is an HTTPS URL pointing to a JSON document that describes the client. This suits clients and servers with no prior relationship, the most common case.
- **Pre-registration**: for a client and server with an existing relationship.
- **Dynamic Client Registration**: for backwards compatibility or specific requirements. It is deprecated as of protocol version 2026-07-28.

Priya's assistant will meet many servers it has never seen, so she starts with Client ID Metadata Documents.